**Can a Viewer stop a dream?**

No. With the Viewer role on Claude Models on Google Cloud (Anthropic managed), a caller can fetch and list dreams through `dreams.get` and `dreams.list`, and that is the extent of it. Dreams is a research preview feature, available by requesting access. Canceling a dream (`POST /v1/dreams/{dream_id}/cancel`) takes the User or Admin role, as do starting one (`POST /v1/dreams`) and archiving one (`POST /v1/dreams/{dream_id}/archive`). The matching IAM permissions are `dreams.cancel`, `dreams.create` and `dreams.archive`.